Getting a Linux bot into a Zoom Video SDK session takes four steps in the example from the Zoom plugin in anthropics/knowledge-work-plugins. The last is `sdk->joinSession(ctx)`. Before it, the bot registers its event delegate with `sdk->addListener(new BotDelegate())`. Earlier still, it calls `sdk->initialize(init_params)` with `domain = "https://zoom.us"`, `enableLog`, a `logFilePrefix` and heap memory modes for raw data. Everything begins with the SDK object obtained from `CreateZoomVideoSDKObj()`.